# Design note: an internal Claude Code marketplace with a bundle and a shared dependency

**Goal.** Backend engineers should get the standard Claude Code plugins without installing them one by one. One of those plugins, `deploy-kit`, needs `audit-logger`, which lives in `your-shared-marketplace` rather than in our own `your-marketplace`.

**Decision 1: publish a bundle.** `backend-standard` is a plugin whose manifest holds a `name` and a `dependencies` array. Claude Code accepts it because `name` is the only field a plugin manifest needs. It depends on `secrets-vault`, `deploy-kit`, `{ "name": "db-migrate", "version": "^3.0" }` and `oncall-runbook`, so a single `claude plugin install` covers all four.

**Decision 2: declare the shared dependency in the marketplace entry.** Besides `plugin.json`, a plugin's entry in the `plugins` array of `.claude-plugin/marketplace.json` can carry `dependencies`.

**Decision 3: allow the other marketplace.** A cross-marketplace dependency needs its marketplace named in `allowCrossMarketplaceDependenciesOn`. The field belongs in the root marketplace, which is the one hosting the plugin the user installs. Here that is `your-marketplace`. This excerpt shows only the `deploy-kit` entry:

```json
{
  "name": "your-marketplace",
  "owner": { "name": "Your Org" },
  "allowCrossMarketplaceDependenciesOn": ["your-shared-marketplace"],
  "plugins": [
    {
      "name": "deploy-kit",
      "source": "./deploy-kit",
      "dependencies": [
        { "name": "audit-logger", "marketplace": "your-shared-marketplace" }
      ]
    }
  ]
}
```

**Open option: organization-wide rollout.** If everyone in the organization should have the bundle, an administrator adds `backend-standard` to `enabledPlugins` in managed settings.